**We already have a working "Research lead" coordinator in Claude Managed Agents with its own helpers. Can I drop it onto another coordinator's roster as is?**

Not as is. Multiagent sessions (beta) allow one level of delegation: a coordinator delegates to the agents on its roster, and a roster member must not have its own `multiagent` configuration. Your Research lead has one, since that field is where its helpers are declared.

Flatten the design instead. List the helpers directly on the new coordinator's roster, which takes up to 20 entries, and move the delegation instructions into that coordinator's `system` prompt. If you still want the lead's research prompt and tools as a specialist, create an agent with them and leave `multiagent` off.